**Vertical presentation extensions in the commerce-agents reference repository**

The anthropics/commerce-agents repository separates core packages, which include the shopping agent, the merchant agent and the shared `commerce_common` code, from example verticals under `examples/`. A vertical is one line of business, and the repository's presentation extensions come from three: travel, telecom and entertainment.

When a vertical needs a UI component beyond the built-in set, it defines a `PresentationExtension`, a type found in `commerce_common/presentation.py`. According to the commerce-builder plugin's `commerce-ui-tools` skill, the extension bundles what the model sees (a tool description and an `input_schema`) with what the server uses (a `payload_model` that validates that same shape, the `component` name, and the enrich hook). The enrich hook is the step in which the server joins facts from records returned during the session, so that the frontend never renders a value the model authored.

Seven such extensions exist in the repository. Travel has two, `examples/travel/api/itinerary.py` and `examples/travel/api/occupancy.py`. Telecom also has two, `examples/telecom/api/plan_matrix.py` and `examples/telecom/api/plan_mix.py`. Entertainment has the remaining three: `examples/entertainment/api/venue_map.py`, `examples/entertainment/api/hold_view.py` and `examples/entertainment/api/event_pacing.py`.

All seven follow one placement rule. Each keeps its types and its card, the frontend piece that displays it, inside its own vertical, and nothing is added to a core package. The types behind the venue map stay with the entertainment example, for instance, and the core packages carry nothing for it.